`DISABLE_ERROR_REPORTING` is the Claude Code environment variable for opting out of error reporting. It takes effect with any non-empty value, such as `1`. Most on/off variables treat `0` or `false` as "off", but this one doesn't: either value still opts out. Error reporting comes back on only when the variable is unset.

```json
{
  "env": {
    "DISABLE_ERROR_REPORTING": "1"
  }
}
```

The example shows the variable under the `env` key of `~/.claude/settings.json`.